`attributionProject` can go in any Claude Code settings file: user (`~/.claude/settings.json`), project (`.claude/settings.json`), local (`.claude/settings.local.json`) or managed. Its type is a string holding a Project UUID, a Project ID, or a billing group on a Claude apps gateway. The key is unset by default. In that state, usage is reported under a claude.ai Project only if another source names one, such as the organization's default from `attributionProjectPolicy`.